**So a law firm signed up, three partners each have their own user profile with us, and the firm wants to pay for their Claude usage. Can all three link the firm's account?**

They can't, because Linked billing (beta on the Claude API) allows only one user profile to link each Claude organization. Anthropic recommends creating one more profile that stands for the firm's organization and linking that one.

The three personal profiles can stay. Requests that the firm pays for send the ID of the firm's profile, while requests that you pay for can keep sending a partner's own profile ID. A person with the Admin or Billing role in the firm's Claude organization approves the link.